Pasting text or uploading files replaces a mailbox connection for three skills in Anthropic's Small Business plugin. Uploaded resumes yield drafts that the owner sends manually in `hiring-screener`, which needs both Calendar and a mail connector (Gmail or Microsoft 365) to run connected. Pasted text serves `ticket-deflector`, whose connected path opens with mail, a CRM or a payments connector. Email text that is pasted or forwarded stands in for Gmail or Microsoft 365 in `inbox-manager`.